`/restock` is a skill in Claude's Small Business plugin, which needs a Pro, Max, Ultra, Team or Enterprise plan. It figures out what to reorder, drafts the purchase orders and supplier emails, and logs them in the books. To do this it runs two other skills from the plugin, `inventory-planner` and `ap-processor`. It can be started by typing `/` in the chat bar and picking it from the list.